Fatima scheduled a summary near the end of a contract-review run, yet the history came back at full length. She wants to know when a requested summary doesn't happen.

In the Anthropic Python SDK tool runner, `runner.compact_before_next_turn()` (beta `compact-2026-09-04`) only schedules a compaction, the replacement of earlier messages with a summary. The pending compaction is skipped with a warning if the run ends on a turn that was cut short with tool calls whose results were never sent, for example with `stop_reason == "max_tokens"`. With the resumption beta, the same goes for a turn whose last complete block is thinking or a server tool's call or result. It is also skipped if the run stops at `max_iterations` or if she uses `break` to leave the loop.

Separately, if the API returns no summary, the runner logs a warning and keeps the history as it is.